Claude Mythos 5.2 cannot be used by an organization that lacks verification through one of Anthropic's verification programs, such as the Cyber Verification Program. The restriction is on access to that model. Claude Fable 5.2 has the same capabilities as Claude Mythos 5.2 and is open to all customers, so an unverified organization can get those capabilities there.